**Adaptive thinking and tokenizer on Claude Haiku 5.5**

Adaptive thinking is on by default on Claude Haiku 5.5 (`claude-haiku-5-5`). As a result, a response can begin with `thinking` blocks. The text of those blocks is omitted unless the request sets `thinking.display` to `"summarized"`. The model's tokenizer also differs: it produces more tokens for the same text than Claude Haiku 4.5 does. Both changes matter to code migrated from Claude Haiku 4.5, particularly code that assumes the first block holds the answer.